After Ruby tool classes are defined, a conversation with Claude starts by instantiating them with `.new` and passing those objects along with a model, a token limit and the messages. The program then walks through Claude's replies using `each_message`, filtering blocks by the class `Anthropic::Beta::BetaTextBlock` to print text, while tools run automatically between replies. The entry point for this beta feature of the Claude API's Ruby SDK is `client.beta.messages.tool_runner`.

```ruby
client = Anthropic::Client.new

runner = client.beta.messages.tool_runner(
  model: Anthropic::Model::CLAUDE_OPUS_5_6,
  max_tokens: 1024,
  tools: [GetWeather.new, CalculateSum.new],
  messages: [{role: "user", content: "Add 8 and 34, then check the weather in Oslo."}]
)

runner.each_message do |message|
  message.content.each do |block|
    next unless block.is_a?(Anthropic::Beta::BetaTextBlock)
    puts block.text
  end
end
```